**US leagues covered by Claude's sports scores**

Claude's sports scores capability, which looks up scores, standings and game stats in the Claude apps, covers six US professional leagues: the NFL, NBA, NHL, MLB, WNBA and MLS. It also covers three US college sports: NCAA football, NCAA men's basketball and NCAA women's basketball. Data for these leagues is currently displayed as text on all platforms, not as a visual widget.